**Q: My offline retry test of `download_cli.py` (claude-agent-sdk-python) sits silent for several seconds. Hung?**

Probably not. The retry path in `download_cli.py` really sleeps, even when `curl` is only a stub. According to the repository's `verify` skill, the delays are a jitter of up to 5s, followed by 2s + 4s. A complete three-attempt run, such as the one you trigger by making the stub `curl` fail with `CURL_EXIT=22`, takes about 10 seconds. The skill's advice is to budget for that time instead of assuming a hang, so give the run at least that long before you interrupt it.